Priyanka runs a small online shop for handmade ceramics and spends most of her working day in Claude. She wants to look after her shop's presence in Bing search without switching to a separate dashboard each time she has a question or a change to make.

The Claude marketplace lists a plugin for this, called Bing Webmaster Tools by Markifact. Its stated purpose is to let users manage and report on Bing Webmaster Tools in Claude. Those are two jobs: making changes, such as submitting URLs, and reading results, such as clicks and impressions. To get it, Priyanka opens the listing at claude.com/marketplace/plugins/bing-webmaster-tools-by-markifact and uses the "Add to Claude" button, which opens in a new tab.